Detecting deletions through Anthropic's Compliance API depends on the kind of record. A remote session, one that ran in the cloud, leaves no list entry once it is deleted, and asking the messages endpoint for it yields 404. Chats removed by users in claude.ai can still be spotted in the listing even though their content is gone. The signal for those chats is a populated `deleted_at` field.